**Conceptually, what happens between "user types a question" and "app shows the matching article" in an embeddings search? I've only built keyword search before.**

With Voyage AI embeddings, semantic search (also called retrieval) has three stages. First, every document in your collection is converted into an embedding, a vector of numbers that lets you measure how similar two texts are in meaning. Second, the user's question is converted into a vector as well. Third, a nearest neighbor search compares the question's vector with the document vectors and picks the most relevant document by distance in the embedding space.

Anthropic has no embedding model of its own. Voyage AI by MongoDB is one provider, and a model such as `voyage-4` can handle the two conversion stages.